**Getting `closed_date`, `hs_is_closed_won` or `hubspot_owner_id` from HubSpot**

A ticket's `closed_date`, a deal's `hs_is_closed_won` and the `hubspot_owner_id` of either are missing from a HubSpot CRM response unless they are requested. Tickets otherwise show `subject`, `content`, `hs_pipeline`, `hs_pipeline_stage` and `hs_ticket_priority`, and deals show `dealname`, `amount`, `closedate`, `pipeline` and `dealstage`. Both also include `hs_object_id`, `createdate` and `hs_lastmodifieddate`. According to the hubspot-api skill in Anthropic's claude-tag-plugins repository, anything beyond these defaults is requested through `properties=`.

```
GET /crm/v3/objects/deals?properties=dealname,hs_is_closed_won,hubspot_owner_id
```